The consolidation column is how the dcf-model skill in Anthropic's anthropics/financial-services repository switches between scenarios. A case selector cell, for example B6, holds 1 for Bear, 2 for Base or 3 for Bull. INDEX or OFFSET formulas in the consolidation column pull values from the matching scenario block, and projection formulas reference that column. The skill recommends the first pattern below and rejects the second, saying the column centralizes logic and eases auditing.

```
=INDEX(B10:D10, 1, $B$6)
```

```
=IF($B$6=1,[Bear block cell],IF($B$6=2,[Base block cell],[Bull block cell]))
```